"It just sits there," says the tester of a brewery's inventory assistant. The agent started reorganizing stock files, reached a tool call and went quiet. The C# app prints the agent's text and handles nothing else.

The agent's toolset uses `BetaManagedAgentsAutoPolicy`, the `auto` permission policy of Claude Managed Agents (beta). Under it, a tool call can pause for the developer's approval, and the reply comes from the application's loop over the session's streamed events. That loop sends a confirmation event:

```csharp
using Anthropic.Models.Beta.Sessions.Events;

var events = client.Beta.Sessions.Events;
Task Send(BetaManagedAgentsEventParams e) => events.Send(session.ID, new() { Events = [e] });
Task Confirm(string id, bool allowed) =>
    Send(new BetaManagedAgentsUserToolConfirmationEventParams { ToolUseID = id, Result = allowed ? "allow" : "deny" });
```

The decision can come from a person or from the app's own rule. When nobody is watching the run, deny. Never allow every paused call.